**Q: All four US regions should behave the same for Claude on Bedrock, right? I was going to deploy in N. California.**

They differ in one respect. For the Messages API on Claude in Amazon Bedrock (`bedrock-mantle`), `us-east-1`, `us-east-2`, `us-west-1` and `us-west-2` all list the Global and US endpoint types, where US is the inference profile that routes across regions in that geography.

Only N. Virginia (`us-east-1`), Ohio (`us-east-2`) and Oregon (`us-west-2`) also carry the "In-region only" mark, meaning direct single-region routing without an inference profile. N. California (`us-west-1`) lacks that mark.

Canada is split as well: Canada Central (`ca-central-1`) lists Global and US, without "In-region only", and Calgary (`ca-west-1`) lists Global and nothing else.